**AI Model APIs in MongoDB Atlas: creating a Voyage AI key**

**AI Model APIs** is the navigation bar entry in a MongoDB Atlas project where you create a model API key, the credential that grants access to Voyage AI embedding models. After signing up for Atlas or logging in, select that entry, click **Create model API key**, give the key a name, and click **Create**. Claude Platform developers may need this step because Anthropic does not offer its own embedding model, and Voyage AI by MongoDB is one provider. For convenience, store the key in an environment variable from a shell:

```bash
export VOYAGE_API_KEY="<your model API key>"
```